# Code review: first managed settings file for a Claude Desktop fleet

**Change under review:** new Claude Code managed settings for laptops that have had none so far. The goal is to keep Claude from using the tools that Claude Desktop adds to Code tab sessions.

```json
{
  "permissions": {
    "deny": [
      "mcp__ccd_*", "mcp__terminal", "mcp__scheduled-tasks",
      "mcp__Claude_Browser", "mcp__computer-use", "mcp__claude-in-chrome",
      "mcp__Claude_Code_iOS_Simulator", "mcp__mcp-registry", "mcp__visualize"
    ]
  }
}
```

**Comment 1, approved.** The nine entries use the names that Claude Desktop gives its MCP servers, so the deny list itself is correct.

**Comment 2, blocking.** These laptops have no managed settings today, and the change doesn't account for that. Please set `parentSettingsBehavior` to `"merge"` as well. That value is what keeps Claude Code applying the policies that Claude Desktop passes to it.

**Comment 3, please confirm intent.** Two of the entries reach beyond the desktop app. If the Claude Code terminal CLI reads these same settings, Claude loses the CLI's built-in `computer-use` and `claude-in-chrome` servers too. Developers who use either one from the terminal should hear about it before rollout.

**Comment 4, follow-up ticket.** This list needs an owner, because Desktop can introduce more servers over time. The names show up as `mcp_server_name` in `tool_decision` events. Whoever maintains the file should add a deny rule for every new Desktop server and write `_` wherever the reported name has a space or a `.`.